Ravi, a machine learning engineer, splits his long training jobs into short pieces because he fears Claude Code will time them out in his terminal. If the MCP (Model Context Protocol) server answers the call with an MCP task, a job the server runs itself, that workaround is unnecessary. Outside cloud sessions and claude.ai chats, a task in the background has no Claude Code time limit by default. The tool call time limits, including the wall-clock limit and the idle timeout, apply only until the server replies with the task.

The picture changes if he makes Claude wait for the result, using `CLAUDE_CODE_MCP_AUTO_BACKGROUND_MS` set to `0` or `CLAUDE_CODE_DISABLE_MCP_TASK_BACKGROUND` set to `1`. Those limits then cover the whole task. Answered status checks count as activity for the idle timeout.